**Auditing a dozen services that call Claude. Is there a master list of what's being phased out?**

There is. Anthropic's model deprecations page shows all API deprecations and pairs them with recommended replacements: https://platform.claude.com/docs/en/about-claude/model-deprecations. The list exists because Anthropic regularly retires older Claude models when safer and more capable ones launch. For your audit, gather the model IDs that each service sends to the Claude API and check them against that page. Where one of your models appears, the recommended replacement tells you which model Anthropic suggests moving to.